**Setting tags on a project: do I pass the `tkey_` ID or the name?**

Pass the name. To set or change tags on a claude.ai project through the Admin API (beta, Claude Enterprise), send each tag key's name, such as `cost_code`, with the value you want. The `tkey_` ID is what you send when adding a value to a tag key's list. With the Python SDK:

```python
import anthropic

client = anthropic.Anthropic()

project_tags = client.beta.organization.apps.projects.tags.update(
    "claude_proj_01KGp4eZNug9ri4kE35RSppq",
    tags={"cost_code": "CC-4410", "team": "research"},
)
```

You get back a `project_tags` object whose `tags` map holds all of the project's tags after the change:

```json
{
  "type": "project_tags",
  "claude_project_id": "claude_proj_01KGp4eZNug9ri4kE35RSppq",
  "tags": {
    "cost_code": "CC-4410",
    "team": "research"
  }
}
```